Your test requests are sent, yet `gcloud storage ls gs://<bucket_name>/<organization_id>/safeguards-data/slab/` keeps stopping with "One or more URLs matched no objects." In the Enterprise Frontier Safeguards (EFS) beta, where customer-owned storage holds Sealed Safety Data in your own Google Cloud Storage bucket, the next move is to contact your Anthropic account team. The Claude Console might already mark the bucket with a label that looks reassuring. That label, **Active**, can be shown ahead of the first objects, which is why you shouldn't depend on it.